While debugging a rejected Claude call with status `400`, look at the form of the value your code sent to identify the end customer. That value is the user profile ID, and a malformed one causes this error on Claude Models on Google Cloud (Google managed). Amazon Bedrock answers a malformed ID with a `400` too, for those requests that are able to carry a user profile ID. Passing this check shows little else, since on both platforms success doesn't confirm that the ID matches a user profile you created.